`availableModels`, Claude Code's administrator-set model allowlist, applies to the `model` frontmatter in skills and commands. When that override stays blocked, Claude Code ignores it and runs the skill or command on the session model. A skill or command that runs in a subagent is the exception: it follows the subagent behavior, in which the subagent runs on a fallback model. The allowlist alone doesn't stop a skill or command from running on a Default model that the list excludes. Preventing that also requires `enforceAvailableModels`.